A graduate student preparing discrete math handouts with Claude wants theorems and examples to stand out the way they do in a published book. She has been describing the look vaguely as "nicer boxes" and would like to ask for something more exact.

The thing to name is tcolorbox, a package for the LaTeX typesetting system. For a polished, publisher-quality look, she tells Claude to use it for colored theorem and example boxes instead of standard LaTeX rectangles. The package gives control over colors, borders, rounded corners and spacing, which makes materials look professionally typeset. Her message to Claude could read:

```
Use the tcolorbox package for the theorem and example boxes instead of standard LaTeX rectangles. Make theorems blue and examples green, with rounded corners.
```